Thousands of product reviews pass through a cosmetics retailer's moderation service, each sent to Claude after the same rulebook, and the developer must decide where the shared part ends. Claude prompt caching has one placement rule: put `cache_control` on the last block whose prefix is identical across the requests that should share a cache. The prefix is everything from the start of the prompt through that block.

For a prompt with a varying suffix, such as timestamps, per-request context or the incoming message, the right spot is the end of the static prefix, not the varying block. In this Messages API service the rulebook is the same on every call, while the product details and the review text differ. The breakpoint goes on the rulebook's final block. Marking the review would produce a different hash on each call, with a new cache write and no read.